A solutions architect auditing a company's MCP servers has opened the change lists of several past revisions side by side, trying to assemble one picture of what is being retired and when.

SEP-2596 (created 2026-04-17, Final) defines a page for exactly that question: the Model Context Protocol deprecated registry at `docs/specification/draft/deprecated.mdx`. It lists every feature currently in the Deprecated state, meaning still in the specification but scheduled for removal, so nobody has to rebuild the picture from scattered changelogs. Each row gives five things: the feature, its deprecation SEP, the revision in which it became Deprecated, the documented migration path, and its earliest removal.

He can compare his servers against those rows and schedule the work. The registry is a derived view, with the per-feature notices and changelog entries as the normative records, and SEP-2596 does not reflect later protocol changes.